**Q: Where do I change how Claude Code formats its responses?**

Use an output style, a custom instruction set that adjusts how Claude works. Each style is a Markdown file matching `output-styles/*.md`. Put it in `.claude/output-styles/` for one project, where it is meant to be committed, or in `~/.claude/output-styles/` to have it in every project on the machine.

Select a style in a session with `/output-style` or `/config`, or set the `outputStyle` key in settings. If a project style and a global style share a name, Claude Code uses the project's.